**Opening a pane when someone types a Claude Code mod's command**

A mod that has registered a `/gallery` command can answer it by opening a pane, the area where the mod draws its elements. The call for that is `$.ui.open`, given an `id` for the pane along with `focus: true` and `closeOnEscape: true` in this example. The call sits in a handler for the `command.run` event, filtered by the command's name:

```javascript
export function register(on) {
  on('command.run', { command: 'gallery' }, async ($) => {
    await $.ui.open({ id: 'gallery', focus: true, closeOnEscape: true })
    return {}
  })
}
```

The JavaScript handler awaits the call, then returns `{}`.